Off does not mean completely silent for the Compliance API. Most activity stops being recorded in the Activity Feed, yet two kinds of entry still get through. For an organization enrolled in Access Transparency, Access Transparency events continue to be recorded. The act of disabling the Compliance API in Claude Console is captured as well, under the activity name `org_compliance_api_settings_updated`.